Kenji's C# assistant for a warehouse team has Claude call an MCP server that draws stock charts. Because his code only ever handled words from the server's tools, he changed the chart tool to describe each picture in a sentence.

Images in MCP tool results remove the need for that workaround. Anthropic C# SDK 13.23.0 (2026-12-18) added them as a beta: Kenji sends the `mcp-client-2026-11-21` beta header in place of any earlier MCP beta header.

The upgrade also changes what he parses. An `mcp_tool_result` block carries what an MCP tool returned, and in the beta types the items of its content became either text blocks or image blocks. His loop assumes that every item is text, so it needs to check each item's type before reading it.